**Briefing: How Anthropic's Business Development Team Uses Claude**

*The article.* "How Anthropic's business development team uses Claude to run inbound and outbound at scale" was published on August 7, 2026 under the product Claude Cowork. Its author, John Albert, is a business development rep (BDR) at Anthropic. He covers three kinds of work his team does with Claude: researching account books, drafting customer replies, and handling ad-hoc requests that used to queue behind data teams.

*The role.* Albert places BDRs at the beginning of the sales process. They qualify inbound demand and build outbound pipeline for the business. Of those two activities he writes, "At Anthropic, those motions now run through Claude first."

*The starting point.* On joining Anthropic, Albert took over the sales inbox. By his account, answering inbound prospects by hand took around 5 hours per day, and the product questions were often the same or similar. He says a lot of that work has since been set up as skills and scheduled tasks in Claude. Personalized customer emails now arrive as drafts, and he reviews and customizes each one before it is sent.

*One-off requests.* Account executives (AEs) often bring the BDR team questions on an ad-hoc basis. If an AE wants to see usage trends for a top account, Albert says the team is a prompt away from a dashboard that highlights them. Among his favorite workflows is an "undiscovered usage" prompt, which looks over an AE's full book of accounts for account-level usage signals where no sales opportunity exists yet. He calls such a finding often a great signal to begin reaching out to the customer.